**Q: Every time I edit my Claude prompt I get nervous. Maybe I fixed one thing and broke something else, and honestly I can't tell. How do people revise prompts without flying blind?**

They use a prompt evaluation pipeline, which is automated testing that scores a prompt on how well it handles a variety of inputs. Once that is in place, you can make a change and immediately see whether it improved performance or hurt it.

That feedback is what allows confident iteration. You edit the prompt, run the evaluation and look at how the scores moved. Without the pipeline you are guessing that an edit was an improvement, and with it you know whether the edit worked.